**`canUseTool` with an `always_ask` tool**

`canUseTool` is the approval callback in the TypeScript Claude Agent SDK. With the options below, it is invoked for `get_temperature` although `allowedTools` lists that tool, because the tool's `permission_policy` (v0.3.301 or later) is `always_ask`. The callback receives the fully qualified name `mcp__weather__get_temperature` as `toolName` and approves the call by returning `behavior: "allow"`. `weatherServer` comes from `createSdkMcpServer()`.

```typescript
options: {
  mcpServers: {
    weather: {
      ...weatherServer,
      tools: [{ name: "get_temperature", permission_policy: "always_ask" as const }]
    }
  },
  allowedTools: ["mcp__weather__get_temperature"],
  permissionMode: "default",
  canUseTool: async (toolName, input) => {
    return { behavior: "allow", updatedInput: input };
  }
}
```